A beekeeping cooperative is commissioning a hive-health advisor, and its contractor has one open ticket: "If the main model says no to a mite-treatment question, let another model try." She needs to know where in her TypeScript code that setting belongs.

It belongs on the beta call. The Claude API's server-side `fallbacks` parameter re-runs a policy-declined request on another model, and because it is in beta, the TypeScript SDK takes it on `client.beta.messages.create`, accompanied by a matching entry in `betas`. For Claude Fable 5.2 backed by `claude-opus-4-8`:

```typescript
import Anthropic from "@anthropic-ai/sdk";

const client = new Anthropic();

const response = await client.beta.messages.create({
  model: "claude-fable-5-2",
  max_tokens: 16000,
  betas: ["server-side-fallback-2026-07-01"],
  fallbacks: [{ model: "claude-opus-4-8" }],
  messages: [{ role: "user", content: "When should I treat for varroa mites?" }],
});
```

The beta namespace, the `betas` entry and `fallbacks` go together. Before shipping she should confirm the platform: Amazon Bedrock, Vertex AI and Microsoft Foundry don't offer the parameter, and the Batches API rejects it.